A worker process for a greeting-card shop creates a Claude client for each batch of verses. The developer wants the network connections released as soon as a batch ends, and has been deleting the variable and hoping for cleanup.

That approach leans on the default behavior of the Anthropic Python SDK, which closes the underlying HTTP connections whenever the client is garbage collected. For a close at a chosen point, the SDK offers two explicit routes. One is calling the client's `.close()` method. The other is using the client as a context manager, which closes the HTTP client when the block exits:

```python
from anthropic import Anthropic

with Anthropic() as client:
    message = client.messages.create(
        model="claude-opus-5-6",
        max_tokens=1024,
        messages=[{"role": "user", "content": "Write a birthday verse."}],
    )

# HTTP client is automatically closed
```